Some requests depend on knowing what already exists in Alteryx, such as which workflows, macros or data are available. In those cases, the Alteryx plugin for Claude has a skill meant to run ahead of any design or building work, finding existing assets and datasets and verifying them. Its name is alteryx-asset-discovery.